A platform engineer whose team packages everything in containers wants a small starting point for a Claude agent that operates software on screen. The first project she opened, the computer-use-best-practices quickstart in Anthropic's anthropics/claude-quickstarts repository, runs locally on macOS only and puts a containerized or Linux variant out of scope.

Its README points to two other projects in the same repository for anyone who wants a minimal containerized starting point. The Computer Use Demo combines Docker with an X11 desktop. The Browser Use Demo combines Docker with Playwright and is browser-only. If her agent needs a desktop, the Computer Use Demo is the match. If all the work happens in web pages, the Browser Use Demo covers that case.